**Trimming the duplicate call from copied vision code**

Run unchanged, Anthropic's Python vision example asks `claude-opus-5-6` the same thing twice through the Claude Messages API: "What is in the above image?", about one JPEG. The two `messages.create` calls differ in how the picture is delivered:

```python
# First request (image_data is the base64-encoded JPEG)
{"type": "image", "source": {"type": "base64", "media_type": "image/jpeg", "data": image_data}}

# Second request
{"type": "image", "source": {"type": "url", "url": "https://platform.claude.com/docs/images/vision-example.jpg"}}
```

After copying the code, delete one call. Either the `base64` request or the `url` request stays, not both.